The eval for a genealogy record summarizer on the Claude API reports an average of 71, and the average says nothing about what goes wrong. The developer has been opening transcripts at random.

Eval hill-climbing gives this job to a fresh analyzer subagent with specific inputs: the train-split rows of `results.jsonl`, each holding the case's full `grade` dict, and the corresponding transcripts. The train split is the set of cases that may be read while iterating, and held-out test cases stay unread. The analyzer finds the cases doing worst on the target metric, plus a couple doing best for contrast. Setting them side by side might show that low scorers merge two relatives who share a name while high scorers keep them apart. It then names the single behavior that most often costs the metric and proposes one change.